Two edit strategies are available to a Java developer who wants the Claude API to edit a conversation's context: one clears tool uses and the other clears thinking. The class for the first is `BetaClearToolUses20250919Edit`, and the class for the second is `BetaClearThinking20251015Edit`. The feature is named context editing. It is beta in the Java SDK, it runs through `client.beta().messages()`, and its configuration object is a `BetaContextManagementConfig` supplied on the request as shown here:

```java
.contextManagement(BetaContextManagementConfig.builder()...)
```